A new hire arrives on Monday, and his manager realizes that the team's effective Claude Code configuration lives only on a few veterans' machines. She wants him to start with everything they have.

Anthropic identifies this as a challenge of large codebases: good setups can stay tribal. Its answer is the plugin. A Claude Code plugin bundles skills (on-demand instructions), hooks (scripts triggered by events) and MCP configurations (connections to external tools and data) into a single installable package. When a new engineer installs that plugin on day one, Anthropic says, they immediately have the same context and capabilities as those who have already been using Claude. Later changes can travel the same way, since plugin updates can be distributed across the organization through managed marketplaces.